**Q: We'd like to live stream a session from our Windows app built on Zoom's Video SDK. What details does the SDK's live stream parameter struct hold?**

The struct is `ZoomVideoSDKLiveStreamParams`, and it has three fields. All three are strings of type `const zchar_t*`. The Zoom plugin's Windows API reference in anthropics/knowledge-work-plugins defines it as follows:

```cpp
struct ZoomVideoSDKLiveStreamParams {
    const zchar_t* streamUrl;           // RTMP URL
    const zchar_t* streamKey;           // Stream key
    const zchar_t* broadcastUrl;        // Broadcast URL
};
```

Two of the fields are URLs with different roles: `streamUrl` holds the RTMP URL, and `broadcastUrl` holds the broadcast URL. The stream key has its own field, `streamKey`. The live stream helper itself comes from `getLiveStreamHelper()` on `IZoomVideoSDK`, the SDK's main interface.